**Controlling scheduled-task approval lifetime and keep awake in Claude Desktop**

How many days a tool approval for a scheduled task lasts became an administrator setting with Claude Desktop v2.7032.0, released on 2026-09-22. The integer goes at `mcp.scheduledTaskApprovalLifetimeDays` in JSON configuration, and device management (MDM) deployments name it `mcpScheduledTaskApprovalLifetimeDays`. That release also let administrators decide whether keep awake is allowed, through the boolean at `workspace.keepAwakeEnabled`, whose MDM key is `keepAwakeEnabled`. The JSON below disallows it:

```json
{
  "workspace": {
    "keepAwakeEnabled": false
  }
}
```